Cyclists stuck at the side of the road describe a mechanical problem to a bike-repair app, which streams advice from the Claude API. Text starts appearing promptly, but the first lines explain how derailleurs work, and the actual fix shows up near the bottom.

The remedy is in the output shape, the structure the prompt asks Claude to follow. Whatever the user acts on should come first, so that the earliest tokens are already useful. Claude writes tokens one at a time, which means the position of a sentence decides when the rider gets to read it.

```text
Answer in this order:
1. The fix, in one or two steps
2. Tools needed
3. A short explanation of the cause
```

The rider can begin the repair while the explanation is still being written. Like any output shape, this one is validated on the app's eval.